**Migration steps: an older agent with an `ant__` custom tool**

Suppose a Claude Managed Agents (beta) agent has a custom tool called `ant__lookup_order`, and you want to give it dynamic workflows, the feature that lets an agent write a workflow and start a run of many agents.

1. **Expect other edits to be blocked.** While a custom tool's name begins with `ant__`, the only update the agent accepts is one that sends `tools` containing no such name.
2. **Make one update.** Rename the tool, for example to `lookup_order`, or drop it, and send the new `tools` in the same `agents.update()` that turns workflows on.
3. **Check the block's current type.** If the agent's `multiagent` block isn't yet `multiagent_20261001`, the change of type replaces the whole block, so send everything you want stored.
4. **Check the `workflows` member.** If the block already has that type and `workflows` is `disabled`, sending `enabled` replaces that member whole. Include its `inline_agents` and `predefined_agents`. Any `predefined_agents` list you send overwrites the stored list.
5. **Inspect the agents it works with.** Session creation is refused with a 400 when an `ant__...` custom tool appears on the session's agent (evaluated after any overrides), on an agent in its roster, or on an agent in `workflows.predefined_agents`. Clean up each one. An update that sends only `tools` and leaves `multiagent` out keeps that agent's stored block intact.
6. **Leave running sessions alone.** Sessions that already exist with such a tool go on. The 400 applies to new sessions.